**My plugin calls MCP tools. How do I fake their responses in an eval suite, and can one case get a different answer from the others?**

In a Claude Code plugin eval suite (`claude plugin eval`), write a mock file named `<tool>.md` under `mocks/<server>/`. Each such file answers one mocked MCP tool, and its body is the tool result. Two substitutions are available: `{{input.<field>}}` for a field of the call's input and `{{file:fixtures/<name>}}` for a fixture file.

For example, `mocks/tracker/get_issue.md` could contain:

```markdown
Issue {{input.id}}
{{file:fixtures/issue.txt}}
```

To vary the answer for one case, give that case its own `mocks/` directory with the same layout. It overrides the suite's mocks file by file, so you only need to copy the mocks you want to change.